**Q: The calculator in the Claude Cookbook tool evaluation example takes `**` like Python does, so surely `round()` and the `math` module work too?**

They don't. The sample calculator in the "Tool evaluation" notebook (September 10, 2025) accepted basic arithmetic and `**`, but the sample report shows the agent hitting errors when it tried common functions. The unsupported ones included:

- rounding and type conversion: `round()`, `int()`
- statistics: `sum()`, `std()`
- logarithms: `log`, `log10`, `ln`
- `math` library functions

On the pH task, the agent (the notebook's Python loop sets `model = "claude-sonnet-4-6"`) tried all three logarithm notations and found none of them defined in the tool. These limits belong to this sample calculator, which is the tool being evaluated in the notebook.